**I want a script that prints the email of everyone in our Anthropic organization. Do I have to write the "fetch next page" logic myself in Python?**

The Python SDK handles it for you. Members are part of the Admin API, which manages the organization itself and sits under `client.beta.organization` in SDK releases from August 26, 2026 on. The list call returns an iterator that fetches more pages as you consume it:

```python
for user in client.beta.organization.users.list(limit=10):
    print(user.email)
```

One detail trips people up: `limit` is the page size, not the total number of results. With `limit=10`, each page holds up to ten members, and the loop keeps requesting pages until it has gone through the whole membership. The default client reads your Admin API key from `ANTHROPIC_API_KEY`.